**Spellbook monthly volume with Claude: is it really over half a million contracts?**

Yes. Anthropic's case study on Spellbook, the legal AI company that builds contract review into Microsoft Word, reports that Spellbook's Claude-powered review agents run across about 530,000 contracts every month. Chat is a separate and larger count: on top of those reviews, Spellbook handles more than 700,000 chat messages from practicing lawyers each month. Jordan Weir, Senior Engineer at Spellbook, said of those messages, "Every single one of those is a lawyer," describing each as "a high-value professional whose time is worth a lot of money."